Token counts alone do not show money, so a Claude API cost audit pairs them with a report of spend for an identical period. That report is grouped three ways, with `group_by[]=model`, `group_by[]=cost_type` and `group_by[]=token_type`, and the auditor totals the `amount` values while remembering that the unit is cents. The range must match the one used for `GET /v1/organizations/analytics/usage`. The Usage and Cost Analytics API serves the spend report here:

```
GET /v1/organizations/analytics/cost
```